**I'm writing help-desk notes for our Claude for Government rollout. What does a user do in the browser after selecting Log in in the Office add-in?**

For Claude for Microsoft 365, in early access in Claude for Government, **Log in** shows a short code in the Claude pane and opens the Claude for Government sign-in page in the default browser. The user then completes four steps in order:

1. Enter their agency email address.
2. Sign in through the agency's identity provider.
3. Acknowledge the U.S. Government system-use notification.
4. Check that the code shown in the browser matches the one in the pane, then select **Approve**.

Your notes should mention that the code is valid for 10 minutes, after which the pane offers **Start over**.